Ivo manages quality assurance at a firm that makes point-of-sale software. His developers have written rules for automatic sign-off, and he isn't sure the rules say what they meant. He wants to see the verdicts first and asks whether a trial run is free.

Claude Approvals, the public-beta agent in Claude Ship that applies an approval policy written as a file in the repository, offers this trial. A team can start in observe mode, which reports what its policy would decide. Ivo can compare those reports with his own judgment and revise the file where they differ. The trial costs money, however. Anthropic's November 23, 2026 announcement says the Claude Ship agents are billed on tokens through usage credits, separately from the plan's included usage, and that this includes observe mode.